An office manager knows that her chats in Claude for Excel are saved in her browser, and she concludes that everything stays on her computer. She tells a new hire as much while attaching a supplier price list to a question about the purchasing workbook.

Local history is only part of the picture. When a user signs in to Claude for Excel with a Claude account and connects directly to Anthropic, the add-in sends the conversations to Anthropic. That includes the content Claude reads from the workbook and any files the user attaches.

In her case, her question, the workbook content that Claude reads and the attached price list all go to Anthropic. The browser holds a copy of the chat history, and clearing it removes only that copy, not the messages or attached files that Anthropic keeps. She corrects what she told the new hire.